**Q: My app already has `phone:write:emergency_location:admin` for creating Zoom Phone emergency service locations one at a time. That should also let me use the bulk endpoint, right?**

That scope is not the one listed for the bulk call. "Batch add emergency service locations" has a granular scope of its own, according to the OAuth reference in the Zoom plugin for Claude (anthropics/knowledge-work-plugins). It comes in two forms:

```
phone:write:batch_emergency_locations:admin
phone:write:batch_emergency_locations:master
```

The scope you hold, `phone:write:emergency_location` with `:admin` or `:master`, belongs to "Add an emergency service location", which adds a single location. An app that calls both endpoints needs both scopes: the singular `emergency_location` one for individual adds and the plural `batch_emergency_locations` one for batch adds.